Contributors to Samir's documentation project are confused: Claude's replies on pull requests show up under some other account's name, and nobody can tell at a glance which comments came from Claude.

The name depends on how Claude Code Action, the GitHub action that runs Claude on pull requests and issues, authenticates. Comments appear as claude[bot] when the action uses its built-in authentication. If the workflow provides a `github_token`, the action uses that token's authentication instead, and comments appear under a different username.

To fix this, Samir removes `github_token` from the workflow file, unless he is using a custom GitHub App. A step without it looks like this:

```yaml
- uses: anthropics/claude-code-action@v1
  with:
    anthropic_api_key: ${{ secrets.ANTHROPIC_API_KEY }}
```

The default GitHub App authentication also requires the `id-token: write` permission in the workflow.